Looking through eval results, a QA analyst at a furniture retailer is puzzled. The results labeled `v1` belong to a change listed third in the plan, and she suspects a mislabel. The label is right, under the single-agent-loop skill from Anthropic's anthropics/single-agent-loop-kit repository, which moves a system of subagents toward one agent loop one measured change at a time.

Each change is scored by running the eval as a new variant. The skill numbers variants in the order the changes are made, not by their place in the worklist in `single-loop/PLAN.md`. The first change made is `v1`, whichever row it came from. Her team chose to do the third row first, so that change became `v1`, and the variant number tells her when a change happened, not where it sits in the plan.